**Matching a follow-on need to the right Claude Platform feature**

Once an application runs code through Claude's code execution tool (a sandboxed container for Bash commands and files), new needs appear. Each of the following maps to a specific feature.

**"I need the file Claude just generated."** Use the Files API. Over REST the request is `GET /v1/files/{file_id}/content`; the CLI has `ant files download`. In the SDKs, PHP uses `$client->files->download()`, Go and C# use `client.Files.Download()`, Rust and Java use `client.files().download()`, and Ruby, TypeScript and Python use `client.files.download()`. Files that code execution creates there persist until you delete them.

**"Code in the sandbox should call my own tools."** That is programmatic tool calling, added in `code_execution_20260120` together with REPL state persistence. Neither is available on Claude Haiku 4.5. If you are on `code_execution_20250825`, getting there means editing the tool's `type` string:

```diff
- "type": "code_execution_20250825"
+ "type": "code_execution_20260120"
```

Result handling can stay as it is, because `code_execution_20250825`, `code_execution_20260120` and `code_execution_20260521` all return the same documented response blocks.

**"My fast model needs strategic direction partway through a task."** A newer code execution version is not the answer here. Look at the advisor tool, which combines a faster executor model with a higher-intelligence advisor model. The advisor provides strategic guidance mid-generation.

**"I want to extend Claude's capabilities through the API in other ways."** Agent Skills serve that purpose.

The first two needs build directly on code execution, since one retrieves what the container produced and the other adds to what code inside it can call. The advisor tool concerns how two models cooperate.